Some agent tools look for a file with one particular name when they work with a repository. To be discoverable by those tools, whichever platform they belong to, the Zoom developer plugin in anthropics/knowledge-work-plugins includes a cross-platform discovery file under that name. The file is the Zoom Plugin's `AGENTS.md`, found at `partner-built/zoom-plugin/AGENTS.md`.